**Is there a way to turn my website into a support bot from inside Claude, and test it first?**

Yes. Quickchat AI is a plugin listed in the Claude marketplace for this job. According to its listing, the plugin lets you build a customer support AI Agent from your website and try that Agent with a real customer question. The website is the starting material for the Agent, and the trial question shows you how it responds to something a customer would actually ask. The listing then describes putting the Agent live on your site or on other channels, including WhatsApp, Slack and email.